A Mac user who has no administrator privileges can still update Claude Desktop, provided the app sits in the right place. Of the two folders that Claude Desktop for macOS can be installed to, only one allows updates without those privileges. It is the user folder, written with a leading tilde as `~/Applications`, and not the system-level `/Applications`.